`resend-cli` is the skill in the Resend plugin for Claude that operates the Resend platform from the terminal. It sends emails, including React Email templates written as `.tsx` files, which are sent via this flag:

```
--react-email
```

The skill also manages domains, contacts, broadcasts, templates, webhooks, API keys and logs on the platform.